**On-call runbook: a subagent monitor that stopped working**

*Scope:* a service that reads session thread streams in Claude Managed Agents to show event deltas, the live previews of an agent's response text. A session thread is one line of work in a multiagent session, and each thread has its own stream.

**Background.** Event deltas need the beta header `managed-agents-2026-04-01`. They are in beta on every model and on all four platforms that offer them: the Claude API, Amazon Bedrock, Claude Platform on AWS, and Claude Models on Google Cloud (Anthropic managed).

**Alert A: the stream URL returns 404.** Work through three candidates.

1. *Missing header.* Inspect the request as it was actually sent. Thread endpoints are beta-gated, so with no managed-agents beta header at all they appear not to exist, and the response is a 404.
2. *Wrong path.* Compare the URL with these two forms. There is no `/threads/{thread_id}/events/stream` endpoint.

   ```
   GET /v1/sessions/{session_id}/events/stream
   GET /v1/sessions/{session_id}/threads/{thread_id}/stream
   ```

3. *Wrong ID.* Confirm the session ID and, on a thread stream, the thread ID.

**Alert B: the stream connects but shows no previews.** First confirm that the URL includes `event_deltas[]`. If it does, the monitor may be attached to a thread that took no part in the turn, since previews are limited to the thread that a connection is reading. List the threads to identify the one that ran:

```
GET /v1/sessions/{session_id}/threads
```

Point the monitor at that thread's stream and pass `event_deltas[]` on the new connection.